**How were MCP extensions categorized before the Experimental, Beta and Stable stages existed?**

There were just two kinds. SEP-2133 defined experimental Model Context Protocol (MCP) extensions, which lived in `experimental-ext-` repositories and came with no stability promise, and official extensions, which lived in `ext-` repositories and had graduated through an Extensions Track SEP. That scheme had no notion of maturity: being official told you an extension had passed that single gate, and not whether its design was settled. SEP-3392, created on 2026-09-25, updated the lifecycle by adding maturity stages, shown by the directory that holds each extension's specification.